**Pre-Release Checklist for a Skill Paired with an MCP Server**

This checklist draws on Anthropic's "The Complete Guide to Building Skills for Claude." An MCP server gives Claude access to a service, and a skill teaches Claude a workflow that uses it.

**1. Manual testing took place on a suitable surface.**
The guide names Claude.ai or Claude Code as best for manual testing and iteration during development. It recommends the same surfaces for end users who interact with skills directly and for individual, ad-hoc workflows.

**2. The installation guide covers the four steps of Anthropic's template.**
- *Download:* Users clone the repo, shown in the template as `git clone https://github.com/yourcompany/skills`, or download a ZIP from Releases.
- *Install:* They open Claude.ai > Settings > skills, click "Upload skill" and select the zipped skill folder.
- *Enable:* They toggle the skill on and ensure that the MCP server is connected.
- *Test:* They ask Claude to do something with the service, such as "Set up a new project in [Your Service]".

**3. The description states outcomes.**
According to the guide, the wording in a README, documentation or marketing determines whether users grasp a skill's value and try it. Its good example says that teams set up complete project workspaces in seconds instead of spending 30 minutes on manual setup. Its bad example calls the skill a folder of YAML frontmatter and Markdown instructions that calls MCP server tools.

**4. The pitch tells the "MCP + skills" story.**
In the guide's sample, the MCP server gives Claude access to a team's Linear projects, the skills teach Claude the team's sprint planning workflow, and the two together enable AI-powered project management.